**Q: I'm new to the Claude Messages API. What kinds of results can the code execution text editor block hold?**

The block has `type: "text_editor_code_execution_tool_result"`. It includes a `tool_use_id` string, an optional `cache_control`, and a `content` object that comes in four types:

- `text_editor_code_execution_view_result`
- `text_editor_code_execution_create_result`
- `text_editor_code_execution_str_replace_result`
- `text_editor_code_execution_tool_result_error`

Each type has its own fields, so check the inner `type` before reading anything else. Here is the block wrapping a create result, whose field is the boolean `is_file_update`:

```json
{
  "type": "text_editor_code_execution_tool_result",
  "tool_use_id": "<tool use id>",
  "content": {
    "type": "text_editor_code_execution_create_result",
    "is_file_update": false
  }
}
```